**Q: A colleague told me that a self-hosted Claude Managed Agents server can only call Anthropic directly. We're mostly a Google Cloud shop. Is he right?**

He is describing the default, not a limit. The `inference.provider` setting decides where the server sends model calls, and it accepts five values: `anthropic`, `bedrock`, `vertex`, `foundry`, and `gateway`. If you leave it unset, the server uses `anthropic`.

For Google Cloud, choose `vertex`, which also requires `inference.region`. The `bedrock` value targets Amazon Bedrock, `foundry` targets a Foundry resource, and `gateway` sends calls to a model gateway at a URL that you supply. The setting's environment variable is `CMA_INFERENCE__PROVIDER`. After you change the server's YAML settings file, restart your servers and check that they started.